The Legal Builder Hub plugin, in Anthropic's `claude-for-legal` repository, puts every community legal skill through three steps before installation. The skill is shown raw, it is scanned for prompt-injection patterns, and it is evaluated against the Legal Skill Design Framework. These steps do not amount to the plugin vouching for a skill. Its README states the division of responsibility directly: "The plugin helps you find and evaluate; you decide what to trust."